Oluwaseun, a data engineer, noticed Claude suddenly reorganizing its saved notes in the middle of a pipeline task. No warning had appeared in his terminal, so he wondered what prompted it.

The answer is likely in the transcript. When Claude writes to `MEMORY.md`, the index of Claude Code's auto memory, and leaves it over 200 lines or 25KB, Claude Code delivers the error to Claude after the write. It does not print a banner in the terminal, so a user may notice the error only by reading the transcript.

Oluwaseun might find either of two messages there. A write that crosses a limit produces the over-limit error. A write that brings the file near a limit without crossing it produces a milder reminder to compact the index instead.